**Where the outputs of newly invented inputs are stored**

Comparing legacy and modernized code on new inputs needs actual records, reports and responses; a status line alone is not enough. Claude saves the legacy side in `fresh/legacy/<id>/` and the new side in `fresh/new/<id>/`. Writing is confined to `analysis/$system/equivalence/fresh/` and two files next to it, one being `FRESH_EQUIVALENCE.json`. The other is an index whose paths are relative to its own folder:

```
{"cases": [{"id": "F01-out", "input": "F01", "title": "…", "legacy": "fresh/legacy/F01/out.txt", "new": "fresh/new/F01/out.txt", "mask": [...]}]}
```

That index is `fresh-cases.json`, written by `/code-modernization:modernize-verify` in the Code Modernization plugin.